**My `list_tabs` returns a nice list, yet the tool result contains nothing but a state block. Bug?**

That's the designed behavior. In the beta browser toolset for the Python and TypeScript SDKs, the four tab members have these return values: `new_tab` and `switch_tab` each return a tab entry, `list_tabs` returns a list of tab entries, and `close_tab` returns nothing. For all four, what Claude reads is the `browser_state` block alone. The SDK builds that block from your driver's state report, the value returned by `_browser_state` (TypeScript: `browserState`), which has to include every open tab. To check what Claude sees after a tab action, look at that report.